A small record label wants Claude to level the loudness of demo tracks with command-line programs and update each track's notes file. Sketching the architecture, the developer leaves out any worker machine, assuming the commands will run somewhere on Anthropic's side.

They will not. The Claude API bash tool (`bash_20250124`) and text editor tool (`text_editor_20250728`) are client-executed. Each action follows three steps:

1. Claude returns a `tool_use` block describing the command or file operation.
2. The label's application performs that action locally.
3. The application sends back a `tool_result` with the outcome.

Anthropic hosts no sandbox for client-side tools, so isolation belongs in the architecture diagram too. The developer adds a container (a virtual machine would also serve) in which the audio commands run. This matters because the commands and file paths Claude supplies are untrusted model output.